An exact error, a platform, a request/response, an event payload, or a code path: these are the pieces of evidence that Claude may be directed to request from someone whose Zoom integration is broken. The direction covers only the minimum evidence still missing, and it applies after Claude has determined which layer is failing, such as auth or webhook. This is the second step in the workflow of the Zoom plugin's `/debug-zoom` skill.